`--profile` pointed at a signed-out profile causes API requests to fail in the latest version of the Claude Platform `ant` CLI, if that profile holds no federation settings. A profile ends up signed out when its stored credentials are removed, for example by `ant auth logout`. The rule has one further condition: it applies unless a key or token is piped to the command.